**A new kind of helper agent in VS Code**

Aisha uses Claude Code in VS Code and also scripts it with `claude -p`. After updating, she sees Claude launching helper agents of a type she had only met in the terminal, and for a comparison test she wants the earlier behavior back.

These are fork subagents, identified by `subagent_type: "fork"`. They were already on by default in the terminal, and Claude Code 2.1.302 (October 16, 2026) turned them on by default in `claude -p`, the Agent SDK, the desktop app and VS Code as well. An environment variable switches them off:

```
CLAUDE_CODE_FORK_SUBAGENT=0 claude -p "Review the open changes"
```

One entry point needs no such setting. `claude mcp serve` never offers fork subagents, so anything Aisha runs through that command does not get them.